**`/ultrareview`**

`/ultrareview` was added in Claude Code 2.1.111 (April 16, 2026) as a command for comprehensive code review. The review ran in the cloud and used parallel multi-agent analysis and critique. The command had two forms. Called with no arguments, it reviewed the current branch. Called with a pull request number, it fetched that specific GitHub PR and reviewed it.

```
/ultrareview
/ultrareview <PR#>
```